**Step 5b of the math-olympiad skill: step back before grinding**

Step 5b of the math-olympiad skill (anthropics/claude-plugins-official) covers proofs that split into cases where one case proves easily and the other resists. Before grinding through the hard case, the skill says to ask whether some route makes the split disappear. The hard case's own hypothesis often implies something strong about an intermediate object that has not yet been examined, and that implication can be used directly in place of the original chain. The skill notes that the split-free proof is shorter and more general.